**How to hand a refused Resumable Messages turn to another model**

This procedure applies to Claude API requests that enable Resumable Messages (beta, header `resumption-2026-10-08`) and stop with a refusal whose `stop_details.resumption.type` is `available_on_other_model`. The goal is for a second model to take over the turn.

1. Copy the value of `stop_details.resumption.token` from the refused response.
2. Build the request again and put that value in `resumption.token`.
3. Point `model` at a model that a fallback credit retry allows.
4. Drop `fallbacks` from the request.
5. End `messages` with every complete block of the turn, the complete blocks of the refused response included.
6. Send the request within 5 minutes.

Step 5 is what makes the second model take over. Its response begins with a `fallback` block. Append the response's `content` to the same `assistant` message that holds the earlier blocks.

If the refusal cut a block short, the second model never sees that incomplete block. Take it off the screen in your application.

You have some room to adjust the request. Besides `resumption`, you can change the same fields that a fallback credit retry can change. Those are the fields in the "Can change" and "Can be removed, not added" groups of the fallback credit matching rules.

Message threads need one more change. If the refused request ran on a message thread, send the full conversation for the retry, either in a new create request or in a request without `thread`.